**Q: I was going to fill the header of my `SKILL.md` with lots of metadata because I figured a Claude skill needs a long list of mandatory fields. Does it?**

It doesn't. According to the README of Anthropic's anthropics/skills repository, the YAML frontmatter at the top of a `SKILL.md` file requires only two fields:

```markdown
---
name: my-skill-name
description: A clear description of what this skill does and when to use it
---
```

The `name` field is a unique identifier for the skill, written in lowercase with hyphens for spaces, as in `my-skill-name`. The `description` field is a complete description covering both what the skill does and when to use it.